**Decision Guide: Where an Enterprise Agent Should Run**

Anthropic's forward deployed engineering (FDE) playbook of December 7, 2026 treats hosting as part of designing the agent platform. That platform comprises the MCP servers linking the agent to company systems, the agent runtime, and the supporting infrastructure.

**What the design must cover**

The runtime is the sandboxed environment in which the agent runs and its tools execute. Its design has to account for isolation, credential handling, and network access. Beside it, the platform must cover container lifecycle management, session state storage, and observability. Time spent on these components early reduces the time spent on production setup later.

**The three hosting options**

| Host | Offering named in the playbook |
|---|---|
| Anthropic | Claude Managed Agents, in public beta |
| A third-party provider | None named |
| The company's own infrastructure | Self-hosted Claude Managed Agents, which keeps the managed harness while the agent runs on premises |

**Questions that usually settle the choice**

In the FDE team's experience, existing constraints tend to decide the matter more than the agent does:

- Where can the data go?
- What does the platform team already operate?
- Who will maintain the agent after handover?
- How much infrastructure does the team want to manage, and have the capacity to manage, itself?

**First build or later build**

For a first agent, the FDE team typically designs the platform next to the use case, because the components are hard to get right in the abstract. From then on the platform should carry over, so that each new agent in the same business unit builds on it.